After a 3D-printing farm trimmed its assistant's prompt by marking every tool for on-demand loading, requests began failing with a 400 error. Removing tools one by one points to the wait tool, `wait_20261101`, a client tool that is part of async tools in the Claude API.

The wait tool is an exception to the usual rules for optional tool definition properties. Of the six, it accepts only `cache_control`, which sets a prompt-cache breakpoint:

```json
"cache_control": { "type": "ephemeral" }
```

The API returns a 400 error when the wait tool carries any of the other five: `defer_loading`, `strict`, `allowed_callers`, `input_examples` or `eager_input_streaming`. The farm's cleanup added `defer_loading`, so the fix is to skip the wait tool when applying that setting. The print-job tools, being user-defined, can stay deferred.